**Conversation passed 150k input tokens on the Messages API and nothing was summarized. Why?**

Most likely the request never opted in. The figure of 150,000 input tokens is the default trigger point for threshold compaction, Claude's automatic summarization of older context, but it only applies once the feature is enabled, and on the Messages API it is off until you ask for it. Two things are required: the beta header `compact-2026-01-12`, and the `compact_20260112` strategy listed in `context_management.edits`. With the Python SDK, pass these arguments to `client.beta.messages.create`:

```python
betas=["compact-2026-01-12"],
context_management={"edits": [{"type": "compact_20260112"}]},
```

With both in place and no custom trigger, compaction starts at 150,000 input tokens. The feature is in beta.